Reading web pages on a self-hosted Claude Managed Agents server shows up on the inference provider's bill, because every fetch brings an additional model request that the provider charges for. An operator can also bound how much of any one page the model takes in, measured in tokens per fetched page. The tool behind those extra requests is `web_fetch`, and the per-page cap is set with `web_tools.max_content_tokens`.